A hotel manager types into a room-pricing agent, "Weekday bookings seem soft in November, I wonder if our rates are too high." The developer has instructed the agent to act without asking permission and worries that it will cut prices on the spot.

The autonomy block recommended for Claude Fable 5.1, the system prompt text that tells the model to finish work without pausing, carries an exception for messages like this:

```text
Exception: when the user is describing a problem, asking a question, or thinking out loud rather than requesting a change, the deliverable is your assessment. Report your findings and stop. Don't apply a fix until they ask for one.
```

The manager is thinking out loud, so the instructed result is an analysis of November bookings with the rates untouched. A later message that asks for lower weekday rates is a change request, and the fix is applied at that point.